**`claude mcp login` and `claude mcp logout`**

`claude mcp login <name>` runs the OAuth flow of a Model Context Protocol (MCP) server that is already configured in Claude Code, and it does so without opening the interactive `/mcp` panel. HTTP servers, SSE servers, and claude.ai connector servers are all supported. Its counterpart, `claude mcp logout <name>`, clears the OAuth credentials stored for a server.

```
claude mcp login sentry
claude mcp logout sentry
```